**Requests with `thinking.block_binding` work when sent straight to the Claude API and return 400 through our proxy. Body is identical. Ideas?**

Compare the headers. The setting depends on a beta that the caller names in the `anthropic-beta` header:

```
anthropic-beta: thinking-binding-controls-2026-08-01
```

If your proxy drops that beta and still forwards `thinking.block_binding` in the body, the request gets a 400 error. An unchanged body with a filtered header fits your symptom.

Pass the header and the field through exactly as the caller sent them. On models with preserved thinking, such as Claude Opus 5.6, callers need the pair to choose `"drop_block"`, for example when their thinking fails the prefix check after they summarize or cut older turns.